"It crashes sometimes" is the entire text of a new bug report that Aiko, on triage duty for a Model Context Protocol (MCP) SDK, opens on a Monday morning. There is no code sample, no version number and no error output, so she cannot make the crash happen on her machine.

Under the MCP SDK tier rules, SDK repositories use a shared set of status labels, one per issue. The one for Aiko's report is `needs repro`, defined as insufficient information to reproduce. She applies it with that exact spelling and asks the reporter for steps. Labeling counts as part of triage, which means labeling an issue and determining whether it is valid, not resolving it. Triage response time is measured from issue creation to the first label.